`response.body().transferTo(...)` moves the content of a binary `HttpResponse` from the Anthropic Java SDK into any `OutputStream`. The call sits inside a try-with-resources block that wraps `client.files().download(params)`. This example targets a stream created by `Files.newOutputStream`, with `params` as the download parameters and `path` as the destination.

```java
try (HttpResponse response = client.files().download(params)) {
    response.body().transferTo(Files.newOutputStream(Paths.get(path)));
} catch (Exception e) {
    throw new RuntimeException(e);
}
```